**Q: The error told me to "remove that setting", so I deleted `permissions.blockWritesOutsideWorkingDirectories` from my settings file. Claude Code is still blocking writes. What did I miss?**

Turning the block off takes two steps. First, remove `permissions.blockWritesOutsideWorkingDirectories` from every settings file that sets it, not only the one you found first. Second, restart Claude Code.

The wording you saw may explain the confusion. Before v2.1.347, both forms of the refusal for writes outside the working directories ended at `remove that setting`, with no mention of a restart. From v2.1.347 on, they end with `remove that setting and restart Claude Code`. If you only need one more writable folder, `/add-dir <directory>` on an existing directory lets you keep the setting on.